# Nested lists: a compact way to learn the advisor pairings

The Claude API advisor tool (beta `advisor-tool-2026-03-01`) lets the request's model, the executor, consult a second model, the advisor, named in the tool definition. Each executor accepts a fixed set of advisors, and any other choice returns `400 invalid_request_error`. The sets nest, so each row below accepts everything above it plus its own additions.

| Executor | Advisors added | Total |
|---|---|---|
| `claude-fable-5-2`, `claude-mythos-5-2` | `claude-fable-5-2`, `claude-mythos-5-2` | 2 |
| `claude-fable-5-1`, `claude-mythos-5-1` | `claude-fable-5-1`, `claude-mythos-5-1` | 4 |
| `claude-opus-5-6`, `claude-opus-5-5`, `claude-opus-5`, `claude-fable-5`, `claude-mythos-5` | `claude-fable-5`, `claude-mythos-5`, `claude-opus-5-6`, `claude-opus-5-5`, `claude-opus-5` | 9 |
| `claude-sonnet-5-6` | `claude-sonnet-5-6` | 10 |
| `claude-sonnet-5-5` | `claude-sonnet-5-5` | 11 |
| `claude-opus-4-7`, `claude-opus-4-8` | `claude-opus-4-7`, `claude-opus-4-8` | 13 |
| `claude-sonnet-5`, `claude-haiku-5-5` | `claude-sonnet-5`, `claude-haiku-5-5` | 15 |
| `claude-opus-4-6` | `claude-opus-4-6` | 16 |
| `claude-haiku-4-5`, `claude-sonnet-4-6` | `claude-sonnet-4-6` | 17 |

To read it, find the executor's row and collect the middle column from the top down to that row. A `claude-fable-5-2` executor stops after row one, so even a `claude-fable-5-1` or `claude-mythos-5-1` advisor returns a 400. The first two rows contain only Fable and Mythos models, which leaves the 5.1 and 5.2 executors with no Opus advisor.

At the bottom, 17 is the full set of models that can advise. `claude-sonnet-4-6` enters in the last row, so only the two executors there can use it. `claude-haiku-4-5` is never added and advises no executor.

One condition sits outside the table. The `claude-opus-5-6` advisor requires data retention, and an organization that doesn't meet that requirement gets a 400 and should name `claude-opus-5-5` instead.